**`status: "completed"` and `status: "failed"` outside async use**

`completed` and `failed` are `tool_result` statuses in the Claude Messages API that say a call has ended, with `failed` adding that it ended with an error. They aren't limited to calls that began as running. Any tool that your application runs may use either value on its first result. Such a call isn't async and doesn't need the wait tool (`wait_20261101`) in `tools`. Batch processing is an exception: there a `tool_result` block can't have `status`.

```json
{ "type": "tool_result", "tool_use_id": "toolu_05", "status": "completed", "content": "3 rows updated." }
```